File expiry in the Claude Files API affects messages directly: a message that references an expired file fails. In the Anthropic PHP SDK (0.43.0 or later, no beta header), expiry is set with `expiresInSeconds` at upload. After that time has passed, a `$client->messages->create()` call containing a block like the one below, where `$file` is the expired upload, does not succeed.

```php
['type' => 'document', 'source' => ['type' => 'file', 'fileID' => $file->id]]
```